A user of Anthropic's Commercial Counsel plugin who has come to trust how contracts get assigned to review skills can turn off the confirmation step. Confirmation is on by default and stays on if the field is absent from `~/.claude/plugins/config/claude-for-legal/commercial-legal/CLAUDE.md`. The plugin's cold-start interview should raise the preference. To skip confirmation, the user sets the value to `false` under `## Review preferences`, where `/commercial-legal:review` reads it. The field is named `confirm_routing`.